**Order of `tool_result` and `text` blocks in a Claude API user message**

`tool_result` blocks go first in the content array of a user message that returns tool output, and any `text` follows all of them. Putting text ahead of a result produces a 400 error. Trailing text is valid provided the assistant turn called only client tools, the ones the developer's code runs:

```json
{
  "role": "user",
  "content": [
    { "type": "tool_result", "tool_use_id": "toolu_01" },
    { "type": "text", "text": "What should I do next?" }
  ]
}
```